Citations and structured outputs are two Claude API features that can't be used together in one request. Each supports a different output guardrail for a non-promptable offering, one with product-enforced limits. Structured outputs have Claude return values that your code looks up, while citations let you check a sentence-form reply against your own content. A single request can use one of the two, not both.